Claude's reply to a batched request is a list of content blocks, not a single string, so collecting the text means looping. For every block in `ok.message().content()`, `block.text().ifPresent(...)` picks out the text blocks, and a second `text()` call on the unwrapped value gives their wording. The `ok` object comes from the success branch of a Message Batches API result, which the Anthropic Java SDK exposes on a `MessageBatchIndividualResponse` as `response.result().succeeded()`.

```java
StringBuilder reply = new StringBuilder();
response.result().succeeded().ifPresent(ok ->
    ok.message().content().forEach(block ->
        block.text().ifPresent(text -> reply.append(text.text()))));
```